**Which Secret name and key does the setup token use on a Helm install of a Claude Enterprise MCP tunnel?**

The Secret is `tunnel-setup` and the key is `setup-token`. When correcting a wrong stored value on an install whose certificate authority (CA) was created by setup, get the token from an Owner for the correct tunnel. Then delete any existing Secret of that name and create it again, pasting the token at the prompt:

```bash
kubectl -n mcp-tunnel delete secret tunnel-setup --ignore-not-found
(
  printf 'Setup token: '; read -rs TOKEN; echo
  [ -n "$TOKEN" ] && printf %s "$TOKEN" |
    kubectl -n mcp-tunnel create secret generic tunnel-setup \
      --from-file=setup-token=/dev/stdin
)
```

Success looks like `secret/tunnel-setup created`. For an install with another install name, replace `mcp-tunnel` with that name in both commands.